# Briefing for administrators: gateway, runner and CLI changes in Claude Code 2.1.268

Claude Code, Anthropic's agentic coding tool for the terminal and IDE, shipped several changes in version 2.1.268 for people who run it across an organization.

**Matching prices.** The Claude apps gateway, which Claude Code clients sign in to, is configured in `gateway.yaml` and keeps a spend meter. When `pricing:` is set in that file, signed-in Claude Code clients receive the same rates through managed settings. As a result, `/cost` and telemetry match the spend meter.

**Network access.** A new managed setting, `gatewayInternalNetworks`, lets administrators allow `/login` to a Claude apps gateway that sits on their organization's own public IPv4 block. Two warnings arrived in the same release. A gateway warns at startup when `access_control.allow_cidrs` is empty, and it warns once, the first time a request arrives from a public address.

**Runner cleanup.** The self-hosted runner gained a flag that is off by default:

```bash
claude self-hosted-runner --remove-session-state
```

With the flag set, each session's per-session directories under `<base-dir>/_sessions/` are deleted when that session ends.

**Machine-readable output.** The commands `claude plugin install`, `uninstall`, `update`, `enable` and `disable` now accept `--json`. Each row of `claude plugin list --json` gained `errorDetails` and `noteDetails`, and the output of `claude auth status --json` gained `configDirectory`.